How much control to keep over changes to an agent's memory is the developer's decision in Claude Managed Agents. A developer who wants to see the edits first can review them before they take effect, while one who does not can allow the memory to be updated automatically. This choice belongs to dreaming, the memory-reorganizing feature that Anthropic released in research preview on May 6, 2026.